A museum audio-guide team clicked **Save** on a storage setting, closed the pop-up unread, and still can't reach Claude Fable 5.1. That model is a Covered Model, which needs 30-day retention unless the organization qualifies for zero data retention. With a legacy zero data retention (Legacy ZDR) arrangement, the procedure is:

1. Open the Claude Console's Data retention page (`platform.claude.com/data-controls/retention`) and select the workspace from the dropdown.
2. Select **Standard data retention**, named **Anthropic managed** in some organizations, such as those approved for Enterprise Frontier Safeguards. Click **Save**.
3. Accept the terms in the confirmation dialog. Retention turns on only after acceptance.
4. Reload and confirm the selection. Covered Model requests from the workspace then succeed.

The setting covers the workspace's requests to every model. If a Business Associate Agreement covers protected health information only under ZDR, that information must stay out of the workspace.